**If I bump the budget purely so that I can tell the agent "stop everything", the paused Managed Agents workflows stay frozen in the meantime, right?**

They don't. In Claude Managed Agents (beta), raising or removing a session's budget resumes the workflow runs that the budget paused, whatever your reason for changing it. A workflow run is a background execution of a multi-agent program that the agent wrote. The exception is a run that a `user.interrupt` also paused: lifting the budget doesn't resume that one.

You still have to lift the budget first, because a session that is `idle` with `budget_reached` answers a `user.message` with 400. So expect the runs to resume once you change the budget, and then send the message asking the agent to stop them. Each stopped run ends with `{"type": "stopped"}`.